Mobile developers at Rafael's company keep asking why their Claude Code cloud sessions can't run builds on their own Macs. The company is on the Team plan, and Rafael is an Owner of the organization.

The developers want to connect a computer to a cloud session, so Claude can use tools and files on that machine. On Team, this has two requirements. Each computer needs Claude Desktop v19.28495.0 or later, on macOS or Linux. An Owner also has to turn on two toggles, **Remote Control** and **Remote tool calling**, at **Organization settings > Claude Code** (claude.ai/admin-settings/claude-code). One toggle alone isn't enough, so Rafael enables both. He then tells the team to check their Claude Desktop version, and that connecting works only in sessions they start themselves outside a project.